A payments-support team has worked through the main list of update changes for its agent server. A cautious engineer asks whether anything rarer was left out, such as a fix that means credentials ought to be swapped.

For self-hosted Claude Managed Agents, less common changes are in `CHANGELOG.md`, which ships inside the new release's archive. The engineer should read the entry for each release later than the one currently installed, including those being skipped on the way to 0.20.0. Security fixes that call for replacing keys are the thing to look for in particular.

The changelog's upgrade procedure is a different matter. Where it describes upgrade steps, the team should follow the procedure on the "Upgrade self-hosted Claude Managed Agents" documentation page in its place. This applies to both Kubernetes and Docker Compose deployments.